**Do I pay session runtime in Claude Managed Agents while the agent is just waiting on an async tool?**

It depends on what the wait is for. With async tools (Managed Agents beta), the agent makes its calls from short scripts that it writes, and runtime accrues whenever the session's status is `running`. That covers stretches in which the agent does nothing except wait for a script, or for a call that the server runs.

A call that waits on your client, such as a custom tool or a confirmation, is different. Once nothing else runs and the session is idle, that wait accrues no runtime. If other work keeps the session `running`, the clock continues.